To see closed litigation matters in the rollup, counsel must add `--all`, because entries marked `status: closed` are excluded unless requested. Narrowing works through other options: `--stale` for matters with a `last_updated` value over 30 days old, `--owner=[name]` for a business, HR or comms owner, `--type=employment` for a matter type, and `--risk=high` (or `critical`, `medium`, `low`) for a risk band. These flags belong to `/portfolio-status`, a skill in the litigation-legal plugin in Anthropic's claude-for-legal repository.